A fleet-maintenance dashboard sends Claude years of service logs along with a driver's description of a rattling noise. Most of the log entries have nothing to do with the rattle, and the answers drift into unrelated repairs.

Grounding the response in quotes addresses this. For long document tasks, ask Claude to quote the relevant parts of the documents first and then carry out the task. This helps current Claude models, including Claude 4.6 and later models and Claude Haiku 4.5, focus on the relevant content and ignore the rest. After the documents, the developer adds:

```text
Find quotes from the service logs that are relevant to the reported rattle. Place these in <quotes> tags. Then, based on these quotes, list all information that would help the mechanic find the cause. Place it in <info> tags.
```

The extracted passages land in `<quotes>`, and the findings built on them land in `<info>`.